`effective_external_key_id` appears in each region status of the `cmek` (customer-managed encryption key) control in the Claude API's beta Google-managed data controls for Claude on Google Cloud's Agent Platform. It holds the ID (`ekey_...`) of the External Key that the region applies now, and it is `null` when the region applies no key. While a replacement key is `pending` or `failed`, the field shows the previous key.

```json
{
  "type": "not_configured",
  "effective_external_key_id": null
}
```